`response.content` holds Claude's bash tool calls in the Claude API Python SDK. Loop over it and select blocks whose `type` is `"tool_use"` and whose `name` is `"bash"`. A truthy `restart` input means killing the shell process, waiting for it, and starting a new one; any other call carries a `command` to execute. Here `bash_session` is your application's wrapper around the persistent shell:

```python
for content in response.content:
    if content.type == "tool_use" and content.name == "bash":
        if content.input.get("restart"):
            bash_session.restart()
            result = "Bash session restarted"
        else:
            command = content.input.get("command")
            result = bash_session.execute_command(command)
```